**Worked example: fitting three people into a four-person template slide**

Suppose `deck.pptx` has a team slide showing four members, you have three, and you want a second slide with the same design. The pptx skill in anthropics/skills handles it by editing the deck's XML.

Unpack the archive and duplicate the slide with the skill's script:

```bash
python3 -c "import sys,zipfile; zipfile.ZipFile(sys.argv[1]).extractall('unpacked')" deck.pptx
python scripts/add_slide.py unpacked/ slide2.xml --after slide2.xml
```

Copying the file by hand is off limits, because `add_slide.py` handles every registration a new slide requires. Had you run it on the packed file, `add_slide.py deck.pptx slide2.xml -o out.pptx`, the `-o` flag would be what stops it from overwriting the input. If slide 2 held a chart, SmartArt or an embedded object, both slides would reference the same part, and editing one chart would alter the other.

To drop or move slides, edit `<p:sldIdLst>` in `ppt/presentation.xml`, then run `python scripts/clean.py unpacked/`.

Now open the slide under `ppt/slides/`. Remove the fourth member's entire group, meaning the image and its text boxes, and check for orphaned visuals in QA. For a list, write one `<a:p>` per item and copy the neighboring `<a:pPr>`. Let bullets come from the layout; `<a:buChar>`, `<a:buAutoNum>` and `<a:buNone>` are for overrides, and a literal `•` is never typed. Bold an inline label such as `Owner:` with `b="1"` on its `<a:rPr>`, as for titles and section headers. If the label ends in a space, its `<a:t>` needs `xml:space="preserve"`.

Finally, zip from inside the directory, deleting any earlier output so removed parts do not survive, and validate against the original:

```bash
(cd unpacked && rm -f ../out.pptx && zip -XrDy ../out.pptx .)
python scripts/office/validate.py out.pptx --original deck.pptx
```